"Applied balance" is a line on a Claude Team plan invoice showing that a credit already on the organization's account was used to pay part or all of that invoice. It is not a new charge, and it is not a discount on the invoice. The credits come from a credit note (the document issued for a partial refund) or from an overpayment on an earlier invoice, and they are applied to the next invoices automatically. This describes Team plans purchased directly on the web.